Leilani designs storefront pages and likes to hand Claude Code screenshots of layout bugs. One morning a full-page capture is refused, and later a different picture vanishes from the conversation. She restarts her router, assuming an upload glitch.

Claude Code reports image problems as request errors, not network errors. Two of the messages are:

```
Image was too large
API Error: an image in the conversation could not be processed and was removed
```

The first explains her refused capture: its size was the problem. The second explains the vanished picture: it could not be processed, so it was taken out of the conversation and is no longer there to discuss. In both cases the image is what Leilani needs to look at. The messages apply across the Claude Code CLI, the Desktop app and cloud sessions.